**Q: Which credential fields accept a `secret:<id>` reference for the self-hosted Agent Proxy? And can I skip the id and enter a file path?**

A secret reference, which points to an entry in the proxy's secrets file, works only in these fields:

* A bearer header value
* A basic password
* An OAuth 2.0 client credentials client secret or private key
* An OAuth 2.0 JWT bearer private key
* An AWS SigV4 secret access key
* A Google Cloud service account key, and any additional header values saved with it

A file path doesn't work on claude.ai. When you save the credential, Anthropic refuses a reference in any other field and any other kind of reference, such as `file:<path>`. The path belongs in the entry's `material` field in the secrets file.